The status of Claude Managed Agents memory stores is beta, and it is the same for every model, including `claude-opus-5-6`, `claude-sonnet-5-6` and `claude-haiku-5-5`. Memory stores give an agent persistent memory that survives across sessions. They are provided by the Managed Agents API on each platform that supports them: the Claude API, Amazon Bedrock, Claude Platform on AWS, and Claude Models on Google Cloud (Anthropic managed).